Whether you need a whole list or just one page of it determines how to read paginated Claude API results with the Anthropic TypeScript SDK. For a single page, await the list method and loop over the `data` property of the result. For the full set, skip that `await` and let the SDK request more pages automatically while you iterate with `for await ... of`.

```typescript
const page = await client.messages.batches.list({ limit: 20 });
for (const messageBatch of page.data) {
  console.log(messageBatch); // this page only
}

const allMessageBatches = [];
for await (const messageBatch of client.messages.batches.list({ limit: 20 })) {
  allMessageBatches.push(messageBatch); // all pages
}
```